**Q: Our chats run for hundreds of turns, and every so often we slip a reminder of Claude's role into the start of its reply. How do we keep doing that after upgrading to a Claude 4.6 or later model?**

Move the reminders into the user turn. What you describe is prefill (a partial assistant message Claude continues from) used for context hydration, meaning periodically refreshing or injecting context. Claude 4.6 and later models and Claude Mythos Preview return a 400 error for prefill on the last assistant turn.

If the hydration belongs to a more complex agentic system, consider two further options. One is tools that contain the context, which you expose or encourage based on a heuristic such as the number of turns. The other is hydrating during context compaction.